Three weeks ago, a financial analyst saved a prompt that summarizes overnight market news every weekday. His company has since updated the app, and he picked **Auto** in his last session, yet the morning job still shows **Manual**.

That is expected for scheduled tasks in the Claude tab of Claude Desktop on third-party (3P). Before release 19.56994.0, every new scheduled task there starts in **Manual**, and updating the app doesn't change the permission mode of a task that already exists. The mode he last picked for a session doesn't matter either, because a new task doesn't take it.

On 19.56994.0 or later, the administrator's `autoModeEnabled` key governs the starting mode of new tasks. Where it is `true`, the analyst can edit his old task and choose **Auto** under **Permissions**, provided that the task's model supports **Auto**.